Anthropic's guide "Building Effective AI Agents" uses customer support escalations to illustrate how an AI agent could work. In its example, an agent handling an escalation could read the issue, check account history, consult knowledge bases, draft personalized responses and loop in specialists. The guide says the agent could do all of this without human intervention.